Claude Desktop on 3P can display a banner asking the user to re-authenticate ahead of the moment when a sign-in stops being valid. For this, an administrator tells the app how long the identity provider keeps a sign-in valid, expressed in seconds as an integer no smaller than 1. The setting, supported from version 1.14271.0 and labelled "Sign-in session lifetime", is the managed-configuration key `inferenceSessionLifetimeSec`.